**Q: How do I see where the reviewer disagreed with the agent in the Claude Cookbook's MongoDB Atlas fraud-review example? And my run shows zero, so is something broken?**

Filter the `audit_events` records of this Claude Managed Agents example for escalations whose human verdict differs from the agent's recommendation. In Python, with `audits` holding the run's audit documents:

```python
overrides = [
    a
    for a in audits
    if a["event_type"] == "escalated_to_human"
    and a["event_data"].get("human_decision") != a["event_data"].get("recommended_decision")
]
```

Zero is expected in an interactive run where you agree with the agent on every escalation. With `AUTO_APPROVE`, the flag that replaces the prompt with a stand-in reviewer, the count is 1, because the stand-in flips the verdict on the seeded transaction `txn-review-struct`.